Some members of a Claude Enterprise organization may not belong to any RBAC Group that appears in `rbac_group_order`. When Claude Code managed settings run in `rbac_groups` mode, those members receive the organization's default Claude Code managed settings. To see what such a member gets, an administrator calls the beta Claude Code Managed Settings API endpoint Get RBAC Group Default Claude Code Managed Settings.